# Troubleshooting: Claude Code ignores a skill's `allowed-tools`

**Symptom.** A skill or a `.claude/commands/` file lists tools in its `allowed-tools` frontmatter, but Claude Code doesn't honor the field.

**Likely cause.** Your organization's managed settings contain `"allowManagedPermissionRulesOnly": true`, the key that limits permission rules from developers' settings. From v2.1.282, Claude Code also disregards `allowed-tools` under this key, depending on where the file came from.

**Check the file's origin.** The field is ignored for:

- a repository's `.claude/` directory
- `~/.claude/skills/` and `~/.claude/commands/`, skills synced from claude.ai included
- a directory added with `--add-dir`
- plugins declared by a `.claude-plugin` manifest inside `~/.claude/skills/` or the project's `.claude/skills/`
- plugins installed from a marketplace or synced from claude.ai, other than exempt sources (v2.1.284 or later)

**Check for an `@inline` id.** A plugin loaded for a single session has an id ending in `@inline`. It loses `allowed-tools` when three conditions are met together:

1. The Claude Desktop app itself started Claude Code for a Code session or Cowork session that isn't a cloud session.
2. The key is in your managed settings, rather than only in an embedding host's parent settings.
3. Claude Code is at v2.1.305 or later.

Outside those Desktop sessions an `@inline` plugin retains the field, with a single exception: a plugin named `anthropic-skills`.

**Rule out the unaffected cases.** Bundled skills and skills that come from managed settings keep `allowed-tools` while the key is on, so this key doesn't explain a problem with them. It also leaves `disallowed-tools` alone: that frontmatter field continues to apply for every skill.